**Graceful fallback for MCP app widgets**

An MCP app tool keeps working in a chat host that cannot display widgets, provided its handler returns meaningful text or JSON, which is the widget's data anyway. Such a host skips the `_meta.ui` metadata and shows the text content normally, so Claude receives the data straight from the tool result instead of through the widget. To verify this, a developer can run the server in a host without the apps surface, or in MCP Inspector, and check that the text degrades gracefully. Both points come from the build-mcp-app skill in Anthropic's mcp-server-dev plugin.